**Q: I'm in finance, not legal. A colleague uses Claude Cowork to brief questions about past decisions, but that's a lawyers-only setup, isn't it?**

It isn't legal-specific. The Claude Cowork briefing setup can work for any role that fields fast questions about past decisions, including support and escalations, compliance and risk, finance, and engineering on-call. A finance question might be whether a new request holds to the assumptions approved in the last forecast. The pattern is the same for every role:

1. Get a skill that knows where your decisions are recorded, from a plugin you tailor or one you describe to Claude.
2. Schedule it so the day is sorted before you start.
3. Run a brief on the question and verify the source line before signing.
4. Close the loop with a connector so the team can find the decision.